A request using the tool search tool begins with a small context. A Claude 4.5 or later model initially has only the search tool and any non-deferred tools, meaning those without `defer_loading: true`. Deferred tools are missing from the context at that point, even though the Claude API request includes their definitions. When more tools are required, Claude runs a search, picks from what the search discovers, and calls the tools it picked.